# Briefing: who can reach what in the docker-memory demo

**Subject.** The docker-memory demo in Anthropic's claude-quickstarts repository runs managed-agent sessions in Docker containers on your own hardware. The agent in each container runs arbitrary bash, so it can read its own environment. The demo limits what it finds there.

**Credentials.** There are three, each with a different blast radius.

- The org credential, from `ant auth login` or `ANTHROPIC_API_KEY`, runs `ant apply` and creates sessions. It never reaches the sandbox host.
- The environment key lives only in the `start.sh` poller and can only claim work. The memory endpoints reject it outright.
- The session token is the single credential inside each container, so an agent cannot claim other sessions' work or read their memories.

**How the hand-off happens.** On the host, `start.sh` execs `ant beta:worker poll --on-work on-work.sh`, taking the environment ID from `claude-lock.json` and the environment key from `.env`. For each claimed work item, `on-work.sh` reads the per-session `secret` off stdin, runs an attached `--rm` container with that secret alone, and returns when the container exits. Items that arrive without a secret are refused. Operators who want additional `docker run` flags set them in `SANDBOX_DOCKER_RUN_ARGS`.

**Controls on the memory store.** Two settings on the store attachment narrow access further. With `access: read_only`, a session may read the store but never write to it, since the file tools refuse writes under that mount. With a different `memory_store_id`, a session gets a blank store that sessions on the first store never see. The demo's README names one store per end user as the pattern.